**Q: With about 100 skills behind one agent, surely Vercel has already had to delete some because they overlapped?**

Not as of Andrew Qu's interview with Anthropic. Qu, Vercel's Chief of Software, maintains d0, the company's internal data science agent, which runs on roughly 100 skills. He said Vercel hadn't hit a ceiling where there are so many skills that the agent reaches for the wrong one, and hadn't reached a point where skills collide and one must be removed. He does expect it to happen, adding, "I'm sure we'll get there eventually." On the model side, Vercel found that Opus, specifically Opus 4.8, was very good at matching a user's intent to skills.